Twenty-five tokens were enough to defeat prompt caching in an Anthropic test: a status line of that size, placed at the start of the system prompt, forced the entire conversation to be written to the cache on each Claude API request. Relocating the line to the close of the newest user turn preserved the cache read. Timestamps and queue positions cause the same full write. The mistake in each case is putting changing text ahead of the stable prefix, the part of the request meant to be reused.